Building playbooks, defining every step and making the process deterministic was one option on the table when an Anthropic security team argued over how tightly to constrain the paths Claude could take in an investigation. Jackie Bow, the Detection Platform Engineering team's technical lead, called that preference the "SOAR-era instinct". By her account, the debate took place early in the development of CLUE, the Claude Looks Up Evidence platform for detection and response.